**`transcripts_storage` when you change buckets**

`transcripts_storage` is the `inference_data_privacy` field that names the bucket for a workspace's Transcripts and Safety Cases, and it has to follow a bucket change. To move an Enterprise Frontier Safeguards (beta) workspace to another Amazon S3 bucket with the Admin API, register the new bucket, activate it, and send the attach request with its ID. If `transcripts_storage` names the old bucket, set it to the new ID in that same request. Detaching the old bucket first is a mistake, because new Sealed Safety Data can then go to Anthropic-managed storage.